The beneficiary field for a widower's Roth account comes back with nothing from any connected system, and his advisor wonders whether to tell him that no one is named. The estate-and-tax-brief skill in Anthropic's Claude for Financial Advisors plugin separates two cases. A beneficiary that no system reported is missing data, not an empty designation. The skill tells Claude to hand it to the `titling-compare` subagent, the helper that compares accounts with the estate plan, as missing and never as "none". The account then comes back "can't compare — actual" on its beneficiary and doesn't produce a missing-beneficiary flag. A beneficiary gap is a flag only when a system that reports beneficiaries shows none on file. For this Roth account, the brief records a comparison that couldn't be made.